**Q: Can every Team or Enterprise organization turn on Claude Code Remote Control? And how do you shut it off?**

Two organization configurations restrict Remote Control, the feature that lets people continue a local Claude Code session from claude.ai/code or the Claude mobile app:

- **Zero Data Retention**: an organization with it enabled can't enable Remote Control.
- **HIPAA configuration**: an organization with it applied can enable Remote Control once it has the unified HIPAA configuration.

On Team and Enterprise plans, an Owner also has to enable the Remote Control toggle in Claude Code admin settings before members can use it.

To turn Remote Control off, use the `disableRemoteControl` setting.